`release` is a top-level key in `cma-server-values.yaml`, the values file of the `cma-server` Helm chart for self-hosted Claude Managed Agents on Kubernetes. Set it to the release version that you used as the tag of your images:

```yaml
release: 1.2.3
```

Leaving the line out does not break the first install. The chart will, however, refuse every later `helm upgrade`, including one that does nothing more than change a setting.